**You have a URL policy and a request hook. What is still open?**

Two things. Some browser requests never pass through the driver's interception, and a hostname the URL policy accepts may resolve somewhere the policy never learns about. Both weaknesses apply to any deployment of the beta browser toolset in the Anthropic Python or TypeScript SDK. The control that handles both is an egress policy, a restriction on outbound connections applied by the container's network. Pay attention to where it is enforced, since rules sitting outside the browser's container are blind to loopback within it.